Amara runs weekly language-exchange sessions and is building a Windows desktop app that joins her Zoom meeting as host. She wants the app to set up small discussion groups itself, so she doesn't have to click through menus each week.

The Zoom plugin's breakout rooms example for the Zoom Windows Meeting SDK, in Anthropic's knowledge-work-plugins repository, says the host receives the Creator role, exposed as the `IBOCreator` interface, and that this role can create rooms. Her app can add rooms one at a time with `CreateBO` or as a batch with `CreateGroupBO`, which takes an `IList<const zchar_t*>*` of names. Both calls return a bool that reports success.

```cpp
bool success = creator->CreateBO(L"Discussion Room 1");

IList<const zchar_t*>* roomNames = /* your list of names */;
success = creator->CreateGroupBO(roomNames);
```

The example checks that `creator` is not null first, since a null pointer means the user lacks the Creator role.